**Anthropic Java SDK: why no data classes?**

*Request and response objects seem like plain bundles of fields, which is the textbook case for a data class. Did the maintainers just not get around to it?*

The omission is deliberate, and the reason is backwards compatibility. Adding a new field to a data class is not a backwards compatible change. Had the Anthropic Java SDK been built on data classes, each field added to a class would have meant a breaking change for the developers who depend on it.

The SDK aims to avoid breaking users whenever a class gains a field, so it stays away from data classes. Requests are created with the builder pattern, for example through `MessageCreateParams.builder()`.